**Claude Code sign-in for remote machines: who has it**

The Claude Code sign-in for remote machines is the one that Claude Desktop can make on the machine where an SSH session runs, for users with a Claude account. It isn't given to every plan and organization, and admins have no way to list the members who have it. There is also no setting that turns off this sign-in alone. Admins should plan for each sign-in to last up to 30 days.